**`.claude-plugin/plugin.json` in a mod**

This file is the plugin manifest, and a Claude Code mod (a plugin whose functions run on events, v2.1.287 or later) needs one. The manifest of the tutorial mod `first-mod` uses no special fields, only `name`, `version`, `description` and `author`:

```json
{
  "name": "first-mod",
  "version": "0.1.0",
  "description": "Counts Claude's tool calls, shows the count beside the spinner, and adds a /tally command",
  "author": { "name": "Your Name" }
}
```